Oskar is a data analyst who needs to list the tools on his company's MCP (Model Context Protocol) server. The server's published description, its Server Card, leaves the API key blank and has a placeholder for the region in its address.

When the MCP Inspector CLI connects with `--server-card`, two flags supply the inputs that the card declares. `--header "<name>: <value>"` fills a header that the card leaves for the user to fill, and header names match case-insensitively. `--card-var <key>=<value>` fills everything else: URL `{var}` templates, and the variables inside a header that the card fixes. It can be repeated, once per variable.

```bash
mcp-inspector --cli --server-card https://example.com/mcp/server-card \
  --header "X-Api-Key: $API_KEY" --card-var region=eu --method tools/list
```

In Oskar's case the key goes through `--header` and the region placeholder goes through `--card-var`.